**My exporter for Claude cloud session transcripts stops as soon as a page has fewer messages than I asked for. That's how I've always detected the last page, but long sessions come out incomplete. What's going on?**

A short page isn't an end signal on the Compliance API's remote session messages endpoint (`/v1/compliance/apps/sessions/remote/{session_id}/messages`, Claude Enterprise only). Responses have a size limit, and when one reaches it, the page closes early with fewer than `limit` messages even though more remain. If you request `limit=100` and receive 40, the transcript may well continue.

Change the stopping condition to look at `next_page`. While it holds a value, fetch another page; once it is `null`, you have reached the end. The message count plays no part in that decision.